Listing and converting an MCP server's tools is not the end of the session's job in a Go program built on the Claude API. Each tool is created with `mcp.NewBetaTool(mcpTool, session)`, and that session must outlast the work of the SDK's beta tool runner, the automatic tool use loop. Close it only once the runner has finished, for example by writing `defer session.Close()` after connecting.